Because 17 + 24 = ? and 24 + 17 = ? are equivalent forms of a single answer, they go in the same bucket when exit-ticket responses are sorted, and no example response may fit more than one bucket. Related rules cover other parts of a lesson package. Answer spaces have as many rows as were requested, each beneath a prompt that says what belongs there. Scripts and worked examples are finished text to say aloud, with every step decided beforehand. All three rules come from the output contract of `k12-lesson-plan-creation`, a Claude for Teachers skill.